Calls to a tow-truck dispatch assistant come in bursts, with long silences between them, and a dispatcher wants the first answer of each burst quickly. The developer set a timer that pings the Claude API every four minutes all night to keep the service-area instructions loaded, and would like to ping far less.

The pings are prompt cache re-warms: `max_tokens: 0` requests that process the shared prefix up to the `cache_control` breakpoint and return no output. Their frequency follows from the cache's time-to-live (TTL), and the default cache needs a re-warm at least every 5 minutes through idle gaps.

The alternative is the 1-hour TTL, set with `ttl: "1h"`. Entries then last through longer gaps, and the `max_tokens: 0` re-warms can go out less often. A TTL still applies, so idle stretches longer than the hour need a re-warm just under it.